**Troubleshooting: a Claude for Government member is blocked or is missing a feature**

Several member complaints trace back to an app version or to a setting on the **Config** page, where administrators turn features on and off.

**Symptom: the Code tab shows "This version of Claude Desktop is too old for the Code tab".**
Release 2026.11.17.1 made a breaking change: the Code tab needs Claude Desktop 3.1623.4 or later. The message stays until the member updates the app. Chat and Cowork aren't affected, so a member who can still chat may have an app that is too old for Code.

**Symptom: the Claude Code command-line tool can't send messages.**
Check the tool's version. Release 2026.11.12.1 set the lowest version that the gateway accepts to 2.1.308, also as a breaking change. Updating the tool restores messaging. The exception is a session signed in through Claude Desktop, which isn't blocked on an older version.

**Symptom: a member can't move Claude Desktop data to another computer.**
Two conditions apply. The **Export and import between computers** setting, added to the Config page in release 2026.11.17.1, is off by default, so it has to be turned on. The member also needs Claude Desktop 6.6395.0 or later. With both in place, the data moves in a zip file.

**Symptom: a member can't make designs or slide decks with Claude.**
Look at **Design in Claude Desktop** and **Slides in Claude Desktop**. Release 2026.11.17.1 added them as two separate Config page settings, both in beta and both off by default. A tenant where nobody has turned them on is behaving as released.